**Decision guide: the three "Block" keys in Claude Desktop on 3P**

Claude Desktop on 3P (third-party deployments) has three managed-configuration keys with similar names and different scopes. Each is a boolean, defaults to `false`, and has been available since version 1.2581.0.

**To stop crash, error and performance reports to Anthropic**, choose `disableEssentialTelemetry` ("Block essential telemetry"). It covers more than those reports, since it also stops the app's product-usage analytics and Claude Code's error reports. Once it is on, the app only logs crashes.

**To stop product-usage analytics from both the app and Claude Code**, choose `disableNonessentialTelemetry` ("Block nonessential telemetry"). These analytics contain no message content. Expect three further effects: Claude Code's error reports stop, Claude Code's plugin auto-updates stop unless its settings allow them, and other nonessential requests to Anthropic stop. The key has a condition as well. It applies only while the app runs in third-party mode, and a user can leave that mode by choosing Claude.ai at sign-in. The `deploymentMode` key is the setting for preventing that.

**To turn off auxiliary features rather than reporting**, choose `disableNonessentialServices` ("Block nonessential services"). It blocks connector and site icons, hosted previews, MCP Apps widgets, spellcheck on Linux, and GitLab and Gerrit status. Users notice this one directly, because a blocked widget shows an error.

The two telemetry keys overlap: either one stops the app's product-usage analytics and Claude Code's error reports. Crash and performance reports fall under `disableEssentialTelemetry`, while Claude Code's product-usage analytics and plugin auto-updates fall under `disableNonessentialTelemetry`.